**Should I just cast to get `{ ...message, content: blocks }` building again?**

I attach screenshots to whatever message comes in. The Anthropic TypeScript SDK v1 refuses the assignment to `Anthropic.MessageParam`.

**Answer:** Check `role` instead of casting. In v1, `MessageParam` is a union of user, assistant, and system types, and system `content` doesn't accept image blocks. A message of unknown role might be a system message, so code has to narrow before it adds or replaces content blocks:

```typescript
const copy: Anthropic.MessageParam =
  message.role === "system" ? message : { ...message, content: blocks };
```

System messages pass through untouched here. A `role` check is likewise required before reading `clear_at` or `output_config`, which exist only on the system type in `beta`.